When activity is missing but another record proves it took place, the claude-for-manufacturing consolidated dataset points at that evidence by source and record, as in `quality_ncrs.csv NCR-2026-0141`. This pointer is filled in only for class 6 rows, stays null for all others, and lives in the column `contradicted_by`. The class itself is a number between 1 and 8, defined in `mismatch-classes.md` under `data-consolidate`, left null for matched rows and stored in `mismatch_class`.